"Set automatically" is a marking on some configuration keys of Claude Desktop on third-party (3P) deployments that work with the Enterprise Admin Console. For such a key, Anthropic fills in the value from the organization's own settings, for example its name or its built-in browser settings, each time an app downloads the configuration. Any value written for the key in the console's hosted configuration has no effect.